A veterinary clinic's booking assistant has to look up open appointments. Today Claude replies with a phrase like "CHECK TUESDAY," and a fragile regular expression catches it.

Tool use in the Claude API replaces that arrangement. It involves three parts: defining each tool according to the tool definition schema, choosing among the `tool_choice` options, and handling tool results. All three are covered at `https://platform.claude.com/docs/en/agents-and-tools/tool-use/overview.md`.

Claude Platform also has async tools, which may be worth reading about if a lookup is slow. Their pages sit in the same folder:

```text
https://platform.claude.com/docs/en/agents-and-tools/tool-use/async-tools.md
https://platform.claude.com/docs/en/agents-and-tools/tool-use/make-tool-calls-async.md
https://platform.claude.com/docs/en/agents-and-tools/tool-use/async-tool-loop.md
https://platform.claude.com/docs/en/agents-and-tools/tool-use/handle-async-tool-output-safely.md
https://platform.claude.com/docs/en/agents-and-tools/tool-use/manage-async-tool-calls.md
https://platform.claude.com/docs/en/agents-and-tools/tool-use/async-tools-with-other-features.md
https://platform.claude.com/docs/en/agents-and-tools/tool-use/async-tool-errors.md
```

The clinic's developer can build the basic tool first, then read the async pages on the loop, safe output handling and errors.